# Briefing: the `videosdk-linux-qt-quickstart` project

**What it is.** The Zoom plugin's SDK wrappers guide, part of `anthropics/knowledge-work-plugins`, uses this project layout to show a Linux desktop app built on the Zoom Video SDK. The app is C++ and Qt, built with Qt Widgets or QML, and it relies on signals and slots for events. It calls the native library `libvideosdk.so` directly in C++, leaving network communication and video/audio processing to that library.

**Where things are.** At the top level sit `README.md`, the run script `run_qt_demo.sh` and a `src/` folder. Inside `src/`:

- `CMakeLists.txt` configures the build for Qt6 or Qt5.
- `config.json` carries the session config.
- `include/` and `lib/` contain the SDK's headers and libraries respectively.
- `bin/` receives the build output, an executable named `VideoSDKQtDemo`.

**Which code does what.** Execution begins in `zoom_v-sdk_linux_bot_qt.cpp`. The remaining classes each have a `.h` and `.cpp` file: `QtMainWindow` provides the main window, `QtVideoWidget` shows video, and `QtVideoRenderer` turns YUV data into RGB. Self video goes through `QtPreviewVideoHandler`, while remote video goes through `QtRemoteVideoHandler`.

**How video is fitted to the window.** `QtVideoWidget::paintEvent` locks the widget's mutex and draws only when the stored frame is not null:

```cpp
QImage scaled = m_currentFrame.scaled(
    size(), Qt::KeepAspectRatio, Qt::SmoothTransformation);
int x = (width() - scaled.width()) / 2;
int y = (height() - scaled.height()) / 2;
painter.drawImage(x, y, scaled);
```

With an 800×600 widget and a 1280×720 frame, for instance, the image scales to 800×450 and is drawn at x = 0, y = 75.